An engineer building a podcast transcript summarizer wants its worker to reach the Claude API using an Okta-issued token. His script requests tokens from `/oauth2/v1/token` on the company's Okta domain and he plans to hand them to Anthropic.

That endpoint is the wrong one for Workload Identity Federation (WIF), the feature that exchanges an identity provider's JWT for a short-lived Anthropic access token. The path `/oauth2/v1/token`, with no authorization server ID in it, belongs to the Okta org authorization server. Okta publishes no signing keys for tokens that this server issues directly, so external parties cannot validate them.

WIF with Okta requires an Okta custom authorization server, and the built-in `default` server counts as one. He should request tokens from a server whose issuer URL is `https://<your-domain>.okta.com/oauth2/<auth-server-id>`, or whose path is `/oauth2/default`.